**A dose with a search, or a referral without one**

Slower, costlier answers that report a label's dose, or referrals that contain no number: a developer picks between these by deciding whether to give Claude web search, such as the web search tool. With it, Claude looks at the product label first, and that lookup brings added latency and search charges. Lacking it, Claude sends the person to the dosing chart on the label, to a pharmacist or to the child's doctor. This trade-off belongs to the medication dosing block, the `<medical_guidance>` system prompt text Anthropic provides for models including Claude Opus 5.6 and Claude Sonnet 5.6.